A law student comparing how open repositories govern behavior opens the GitHub repository anthropics/claude-code-playground and wonders whether its community rules were written from scratch or borrowed. The repository is a collection of Claude Code setups, skills and demos maintained by the Anthropic DevRel team, and its rules live in the file `CODE_OF_CONDUCT.md`. That file is titled "Contributor Covenant Code of Conduct", and its attribution says it is adapted from the Contributor Covenant, version 2.1. One part has a second influence: the Community Impact Guidelines, which set the consequences for violations, were inspired by Mozilla's code of conduct enforcement ladder. The student can therefore cite two origins, Contributor Covenant 2.1 for the document and Mozilla's ladder for the graded consequences.